Because limits on whom a party may deal with are sensitive to jurisdiction, and because a legal team's own posture on them matters, Claude is told to ask the user when the team's playbook has no position. The terms in question are employee non-solicits, customer non-solicits, non-competes, exclusivity, and any other limit on who else the receiving party can engage with. Anthropic's commercial-legal plugin, in the claude-for-legal repository, groups these as restrictive covenants within its nda-review skill for triaging NDAs.